**What's the practical difference, for site restrictions, between adding a `self` entry and listing a separate agent as a subagent?**

It comes down to who owns the web settings. Both kinds of entry go in the `predefined_agents` list of `subagents` in a Claude Managed Agents (beta) multiagent session.

```json
{"type": "self"}
```

This entry has no `web_search` or `web_fetch` settings of its own. It follows whatever the session's agent currently has, so an update to the session's lists carries over to it.

A listed agent brings its own `allowed_domains` or `blocked_domains`, and those stay as its definition set them when the session was created. It is still also bound by the current lists of the session's agent and the lists of any agent that called it.